A compliance analyst keeps dozens of policy files and worries that a colleague will open a draft fix and treat it as the approved text. She once saw a file ending in "v2" circulate as if it were final.

The `/policy-redraft` skill, part of the regulatory-legal plugin in Anthropic's claude-for-legal GitHub repository, addresses this through the name of the file it produces. The skill drafts a marked-up policy change that closes a regulatory gap, and saves it as:

```
[policy-name]-proposed-redraft-[YYYY-MM-DD].md
```

It rules out both `[policy-name].md` and `[policy-name]-v2.md`. The skill describes the word "proposed-redraft" and the date as "load-bearing", since together they keep the draft from being mistaken for the current version of the policy.